10Clouds Financial Institutions is a Select partner in the Claude Service partners directory. It calls itself an enterprise AI company that helps financial institutions and e-commerce organizations deploy Claude-powered solutions in production. The company says that its proprietary AIConsole platform and its team of 100+ AI, banking and technology experts enable enterprises to launch AI agents, AI workflows and agentic commerce solutions at scale.